**What `tool_use` asks of a Resumable Messages client**

`tool_use`, as the `stop_reason` of a response with no `available` resumption token, leads to two steps in Resumable Messages, the Claude API beta that lets a request pause. First, the client adds this response's `content` to the turn's `assistant` message. Second, it follows the feature's rules for client tools. The second step covers more than the final response, because responses earlier in the same turn can contain tool calls too.